After a hundred turns, a coding agent that migrates an old codebase is still carrying every file listing and test log it ever requested. Those outputs stopped mattering once the fixes landed. The developer has written a script that deletes old messages, and it keeps damaging the shape of the conversation.

Context editing, a beta feature of the Claude API, is meant for this case. It clears stale tool results and thinking blocks from the transcript as a long-running agent accumulates turns. It fits when old tool outputs are no longer relevant and the transcript should stay lean without losing the conversation structure.

To replace the script, the developer calls `client.beta.messages.*` with the beta `context-management-2025-06-27` and adds the strategy type `clear_tool_uses_20250919` to `context_management.edits`. Cleared content is removed, with no summary in its place.